**I'm building the crop-and-magnify tool from the Claude Cookbook. What goes into the first message so Claude gives usable coordinates?**

Send one user message with three parts. The question comes first. Each image follows, pre-resized by the notebook's Python helper `prepare_image` and sent as a base64 `image/png` block, with a text label before it that gives its width and height in pixels. With several images the labels read "Image 0", "Image 1" and so on; a single one is "The image".

```python
label = f"Image {i}" if len(views) > 1 else "The image"
content.append({"type": "text", "text": f"\n{label} is {view.width}x{view.height} pixels:"})
```

`views` lists the resized images and `content` collects the message blocks. A closing note says that pixel coordinates start at (0, 0) in the top-left corner, with x increasing right and y increasing downward, and that the zoom tool is for small details like legends, axis labels and closely spaced values.